Calling an unnamed company "high-growth", "leading" or "differentiated" in a sell-side teaser is acceptable on one condition: the word has to be true. A balance also applies to the financials, where there should be enough to qualify serious buyers and not so much that tire-kickers (non-serious parties) waste the deal team's time. Both points, including the standard of "aspirational but accurate language", are advice from the teaser skill in the Investment Banking plugin of Anthropic's anthropics/financial-services repository.